**When your shell script becomes the courier**

If a script of yours launches the sandbox for each self-hosted Claude Managed Agents (beta) session, it also has to deliver the session's credential. The claimed work item reaches the script as JSON on standard input, with the credential in `secret`:

```bash
ANTHROPIC_WORK_SECRET="$(jq -r '.secret // empty')"
export ANTHROPIC_WORK_SECRET
```

Pass the variable only to the sandbox serving that session, for example with `docker run -e ANTHROPIC_WORK_SECRET`. This snippet needs `jq` on the poller host. The duty arises from the `--on-work` flag. Leave it off, and `ant beta:worker poll` claims and runs sessions in one process and relays the secret without your help.